For a problem whose difficulty lies in the reasoning, and where no recent information from the web is needed, it helps if Claude can consider several angles before settling on a conclusion. The capability that allows this is extended thinking. An analysis of a philosophical concept fits the pattern, since the task calls for careful thought and not for current news or other fresh facts.